**What a Claude Code mod's `Text` and `Box` gained in November 2026**

Authors of Claude Code mods got three new options for the `Text` and `Box` elements on November 16, 2026. A mod's `Text` began accepting the value `"clip"` for `wrap`, written `wrap="clip"`, along with `maxLines`. A mod's `Box` began accepting the value `"scroll"` for `overflowX`, written `overflowX="scroll"`. The release that delivered all three was Claude Code 2.1.326.